**`HuggingFaceEmbedding` with `BAAI/bge-base-en-v1.5`**

`HuggingFaceEmbedding` is the LlamaIndex class, imported from `llama_index.embeddings.huggingface`, that creates an embedding model object from a HuggingFace model name. The Claude Cookbook RouterQueryEngine notebook (March 1, 2024) sets its `model_name` to `BAAI/bge-base-en-v1.5` and stores the object as `embed_model`. In that Python notebook it works alongside Claude Opus 5.5, which acts as the LLM.

```python
from llama_index.embeddings.huggingface import HuggingFaceEmbedding
embed_model = HuggingFaceEmbedding(model_name="BAAI/bge-base-en-v1.5")
```